**Need timestamps for every revision of an agent. Do I have to write the paging loop myself?**

No. Claude Managed Agents (beta) has a list versions operation that returns an agent's full version history. The results are paginated, and the SDK can fetch every page for you. In Python, iterate over the result of `client.beta.agents.versions.list`:

```python
for version in client.beta.agents.versions.list(agent.id):
    print(version.version, version.updated_at.isoformat())
```

Each item carries its number in `version` and its timestamp in `updated_at`, which lets you track how the agent has changed over time. Updates that changed nothing don't add entries, because the API creates a new version only when the configuration differs from the current one.